**I just ran `/litigation-legal:oc-status` for the first time and I'm a bit lost. Where did everything go, and how do I tell whether it skipped any of my matters?**

Look in `oc-status/` for a folder named with the day of the run. In Anthropic's litigation-legal plugin, this command drafts status-request emails to outside counsel and writes each run to a dated folder:

```
oc-status/
├── _README.md
└── [YYYY-MM-DD]/
    ├── _summary.md
    ├── [slug-1].md
    ├── [slug-2].md
    └── ...
```

Each `[slug].md` file is one markdown email draft for one matter, named by that matter's slug, its short identifier. To check for skipped matters, open `_summary.md`, which records what ran, what was skipped and why.